A theater's costume department lends garments to other companies, and its developer has written lookup functions for what hangs on the racks and what is on loan. She has tried Claude's reasoning in plain chat and has tried function calls separately, but she has never seen the two working in one program.

The Claude Platform example "Build an agent that thinks across tool calls" puts them together. In it, a developer builds a small inventory agent on Claude that combines thinking, the work Claude does before it answers, with tool use. Agent work is among the tasks where thinking helps most, because the answer depends on steps.

One rule matters from the start: during a tool loop, the application must store the thinking blocks from Claude's responses and send them back. Thinking adds no facts that Claude lacks, so the costume records still have to come from her tools.